**Briefing for reviewers of "When to invoke" scenarios**

This briefing is for anyone checking a Claude Code plugin agent file against the triggering guide in the agent-development skill of Anthropic's plugin-dev plugin. It covers the scenarios, which are the bullets under the agent body's "When to invoke" heading.

**Count.** The guide sets a floor of 2 scenarios, usually one explicit plus one proactive, and recommends 3-4, adding one implicit or edge case. A list longer than 5 exceeds the maximum, since the extra bullets bloat the body without adding routing signal.

**Names.** Each bold lead should be a short noun phrase that identifies the situation type. "User-requested review after a feature lands" and "Proactive review of newly-written code" pass. "Normal usage" fails for not being specific, and "User needs help" fails for being vague.

**Coverage beyond direct requests.** The guide supplies three models for triggers where the user has not asked outright. After authoring database access code, the assistant checks for SQL injection and other database-layer risks. A complaint that code is confusing is handled as an implicit request to refactor for readability. Multiple edits to test files prompt a check that the tests still meet quality and coverage standards.

**Scope.** A scenario states the trigger condition only, and output format belongs elsewhere in the file. The guide's example defers by telling the agent to report findings "as specified in the Output Format section".

**Reference point.** The guide's code review agent template, which reviews code for adherence to project guidelines and best practices, has three scenarios. When a user asks about a feature just implemented, the agent reviews the recent diff and reports findings. When the assistant has just written new code, it runs a self-review before declaring the task done. When the user signals readiness for a pull request, the agent reviews the full diff first.